Reading a Claude Managed Agents session and removing it differ only in the HTTP method. In cURL terms, adding `-X DELETE` turns a request for the session's details into a request that deletes the session. Everything else stays fixed. There is no request body in either case, and the headers are `Content-Type: application/json`, `x-api-key`, `anthropic-version: 2026-10-21` and the beta header `anthropic-beta: managed-agents-2026-04-01`. The address that answers both `GET` and `DELETE` is `https://api.anthropic.com/v1/sessions/$SESSION_ID`.